**Q: I run a small website and also chat with Claude. What say do I actually have over content that shows up in Claude?**

You have two separate kinds of control, one for each role. As a site owner, you can control what appears in Claude outputs that use web search, which is when Claude looks things up on the web to answer. As a user, or simply a member of the public, you can report problematic content. That covers both content another user has shared publicly and content you received yourself in a Claude output. Anthropic has different reporting instructions for each type of concern, so first work out whether your issue involves your own site appearing through web search or problematic content you came across.